**Q: Every laptop we manage has `otlpContentCapture` deployed, so I assume cloud Cowork sessions always respect it too?**

They don't always. For a Cowork session that runs in the cloud, what governs the content in its OpenTelemetry events depends on where it starts.

Started from Claude Desktop, it follows your organization's **Content capture** checkboxes in **Organization settings > Data and privacy**. It also follows the `otlpContentCapture` device key, but only when Claude Desktop sends the key's list as the session starts. A session that starts without the list follows the checkboxes alone.

Started on the web or in the mobile app, a cloud session follows just the checkboxes. Cowork monitoring is a Team and Enterprise plan feature.